Exploring a codebase takes three abilities: listing files, reading them and searching through them. In the Agent SDK workshop breakouts (`anthropics/agent-sdk-workshop`, Python), the pre-built tools `list_files`, `read_file` and `search_code` provide them, and any directory can be what they read from. The three are bundled as the tool category named `code`, which a participant adds to the `TOOL_CATEGORIES` list in the breakout's `config.py`.

```python
TOOL_CATEGORIES = ["code"]
```